Everything at a moving company's dispatch platform is configured through environment variables, by house habit. The developer wiring quote-estimation agents to the model proxy can't find variable names for the model-name translation table or for the extra fields that the token server wants.

Those variables don't exist. On a self-hosted Claude Managed Agents server, three model gateway settings can be set only in the YAML settings file:

- `inference.gateway.model_map`, which maps the model IDs that agents name to the gateway's IDs.
- `inference.credentials.exchange.params`, a map of up to 16 extra request parameters.
- `inference.credentials.exchange.headers`, a map of extra headers for the token endpoint.

The last two apply only with `inference.credentials.supplier: oauth_exchange`.

```yaml
inference:
  credentials:
    exchange:
      headers:
        X-Depot: "0042"
```

Quote every value in `model_map` and `exchange.headers`. The rule matches `inference.headers`, where an unquoted value that YAML doesn't read as text, such as `true` or `0042`, stops the server from starting.